**Q: Curious what the agent actually thought of the calculator's naming in that Claude Cookbook tool evaluation example. Did it want the tool renamed?**

It did not. The "Tool evaluation" notebook (September 10, 2025), whose Python agent loop uses `model = "claude-sonnet-4-6"`, prompts the agent to comment on tool names and input parameters in its feedback. Across the sphere, standard deviation and pH tasks in the sample report, the agent consistently called the name "calculator" clear and descriptive. Its criticism went to the tool's `expression` parameter, the input that holds the math to evaluate. The agent described the parameter as straightforward or clear but undocumented: nothing said which syntax to use or which operations and functions were supported.